When a plugin's connectors are missing in Claude Desktop, the plugin's own page is the place to check. If the cause is a connector file like `.mcp.json` that begins with an invisible byte-order mark, that page identifies the file and explains the fix. Since v18.35363.2, released on 2026-12-04, such a file yielded no connectors at all. The exception covered plugins provisioned by your organization in third-party deployments.